**Is `claude-mythos-5` getting shut off soon? How do I check?**

Look it up on the Claude Platform "Model deprecations" page: https://platform.claude.com/docs/en/about-claude/model-deprecations. A developer goes there to learn whether a Claude model is still active and which retirement commitment applies to it.

Claude Mythos 5, released June 9, 2026, is listed as "Active (verification required)", and its retirement is set for not sooner than June 9, 2027. That wording names the earliest possible date, so it doesn't announce a shutdown on that day. "Verification required" means that only organizations verified through Anthropic's verification programs, such as the Cyber Verification Program, can use the model. Claude Mythos 5.2 is the current Mythos model, and a migration guide covers moving to it from Claude Mythos 5.